**Keeping exported local transcripts up to date**

Sessions on users' machines can gain messages after a first export from the Compliance API, which serves them to Claude Enterprise organizations. Catching the additions takes a repeated poll of `GET /v1/compliance/apps/sessions/local` with windows that overlap in time. Each pass reaches back to a few minutes before the prior pass began. The overlap yields repeats, so the integration removes duplicate sessions by `id`, fetches each transcript again from `GET /v1/compliance/apps/sessions/local/{session_id}/messages`, and removes duplicate messages by `id`. The list filter that sets the window's lower bound is `updated_at.gte`.